An agricultural-sensor company runs everything in Google Cloud, and its engineer Ines wants to generate field reports with Claude from the terminal. She is unsure whether she needs an Anthropic key or a browser sign-in first.

For Claude Models on Google Cloud (Anthropic managed), she needs neither. The `ant` CLI uses Google Application Default Credentials instead of `ant auth login` or an API key. After setting up those credentials, she gives the CLI her project ID and workspace ID, either as environment variables or as flags:

```bash
export ANTHROPIC_GOOGLE_CLOUD_PROJECT=YOUR_PROJECT_ID
export ANTHROPIC_GOOGLE_CLOUD_WORKSPACE_ID=YOUR_WORKSPACE_ID
```

The matching flags are `--google-cloud-project` and `--google-cloud-workspace-id`. An API key, an authentication token, a configuration profile, or Anthropic's federation variables can take precedence over these settings, so she leaves competing ones unset. Running `ant auth status` should then show the `Google Cloud` row marked `(active)`.